**I have a passphrase-protected private key lying around. Can I reuse it for certificate auth between the Claude apps gateway and our identity provider?**

Not in that form, because the key has to be unencrypted. Certificate client authentication, which you turn on with `oidc.token_endpoint_auth_method: private_key_jwt` in `gateway.yaml`, needs a private key that is:

* RSA, at least 2048 bits
* unencrypted
* in PKCS#8 or PKCS#1 PEM form

A key that misses any of these conditions stops the Claude apps gateway from starting. You also need a certificate for that key, and both go in the `client_assertion` block as `private_key_pem` and `certificate_pem`. The gateway server must run Claude Code v2.1.284 or later to use this method.